Ease of implementation points toward scheduled retrieval when connecting Claude ticket routing to a support system. Writing code that periodically collects new tickets and routes them is simpler than building a service that reacts to webhook events from the ticketing system. A team that wants the easier build, and whose ticketing system offers suitable APIs, would pick the scheduled design, known as pull-based integration.